**How to set up lead criteria in the speed-to-lead skill**

The speed-to-lead skill belongs to Anthropic's Small Business plugin, published in the GitHub repository anthropics/knowledge-work-plugins. It sorts inbound inquiries against the owner's qualification criteria, a written description of the work the business does and does not take on. Claude sets those criteria up as follows.

1. **Read `qualification.md` first.** This reference file holds the owner's criteria, saved once and reused every run. Claude is told to read it before asking anything, since interviewing the owner again each time makes a skill built for speed feel slow.

2. **If no criteria exist yet, draft from evidence.** Claude does not open with a questionnaire. It pulls closed-won deals from HubSpot and paying customers from QuickBooks.

3. **Look for five things in that data:** the services that won deals actually involve, the size and type of customer, the geography and how far the owner realistically travels, the deal sizes worth the owner's time, and patterns among lost or refunded deals.

4. **Show the draft and ask for one correction pass.** The skill's sample draft closes with "Anything I've got wrong?"

5. **With no CRM and no accounting connector, try two paths in order.** Claude first asks for a couple of lines covering what the owner takes on, for whom, how far they travel, and what is too small to be worth it. If the owner would rather not answer, Claude drafts the criteria from the services, locations and sizes in the inquiries themselves and confirms that draft once.

Every route ends in a written draft, one round of corrections, and criteria saved to the file. In the skill's words, "Zero connectors is a supported path, not a degraded one."